**Code Style Guidelines of the example DOCX skill**

"Code Style Guidelines" is a short part of the example DOCX skill in Anthropic's November 19, 2025 article "How to create Skills." A skill is a SKILL.md file of custom instructions for Claude. The guidelines are marked "IMPORTANT" and apply when Claude generates code for DOCX operations. They tell Claude to write concise code, to avoid verbose variable names and redundant operations, and to avoid unnecessary print statements.